So that a trial forecast reads like a careful analyst talking a colleague through the case, rather than a machine printing compressed facts, one set of writing rules governs every step that produces report text. Those steps cover the summary, the narrative, the appendix, condensing, copy-editing and edits to the claim ledger. In each of these prompts the rules come before the task instructions and override the rest of the prompt. They live in the file `prompts/STYLE_GUIDE.md` of the clinical-trial-forecast skill, part of Anthropic's anthropics/life-sciences repository on GitHub.